`cleared_thinking_turns`, `cleared_tool_uses` and `cleared_input_tokens` are the statistics in `context_management.applied_edits`, the Claude API response array that reports context editing (beta, header `context-management-2025-06-27`). An entry for thinking block clearing (`clear_thinking_20251015`) carries `cleared_thinking_turns`. An entry for tool result clearing (`clear_tool_uses_20250919`) carries `cleared_tool_uses`. Both kinds of entry include `cleared_input_tokens`. An example array in JSON:

```json
[
  {
    "type": "clear_thinking_20251015",
    "cleared_thinking_turns": 3,
    "cleared_input_tokens": 15000
  },
  {
    "type": "clear_tool_uses_20250919",
    "cleared_tool_uses": 8,
    "cleared_input_tokens": 50000
  }
]
```